The maintainer of a small customer-support bot worries that his Rust program will stop compiling whenever the Claude API gains a new field or a new kind of value.

The Anthropic SDK for Rust is designed against that, according to the CLAUDE.md guide in the anthropic-sdk-rust repository. Public structs and enums are `#[non_exhaustive]` or have private fields, so that a new field, variant or enum value is not a break. An enum or a union keeps what it doesn't know in `Unknown`, or in `Other` where the spec allows any text.

The guide also defines what counts as public: anything with a public path from the crate root. New things start as `pub(crate)`, which is visible only inside the crate. A deprecated item is marked this way:

```rust
#[deprecated(note = "use …")]
```